Noor is a developer at a travel startup who spends her day in Claude Code, while her support lead uses Claude. Both want access to the company's chatbot workspace, and Noor is asking what she'll have to download, host or generate before either can begin.

With the Chatbase connector, there is nothing to install. It is a remote MCP server, so the tools it gives Claude are reached without running anything locally. Users sign in with Chatbase over OAuth 2.1, and no API key is involved. The one prerequisite is a Chatbase account, which is required. The connector works in Claude, in Claude Code and in any MCP client, so Noor and her colleague can each use it from the tool they already have open and sign in with Chatbase from there.